# The loading timeline of a Claude Code session

Claude Code extensions do not all enter Claude's context at the same moment. Context is the material Claude sees when it handles a request, and each extension has its own schedule for adding to it.

**CLAUDE.md arrives at the start and stays.** CLAUDE.md files hold persistent instructions such as project conventions. The files at the managed, user, and project levels load when the session starts, and their content remains part of every request afterward.

**Skills arrive in two stages.** A skill is a markdown file of knowledge, workflows, or instructions. By default, a session begins with only the names and descriptions of model-invocable skills, meaning those Claude may load on its own. Claude sees those names and descriptions in every request. The full content enters the conversation later, when you type `/<name>` or Claude loads the skill automatically, so the cost is low until the skill is used.

**MCP servers follow a similar pattern.** MCP connects Claude to external services and tools. At session start, Claude Code loads the tool names and server instructions of connected servers. The full JSON schema of a tool waits until Claude needs that specific tool. Tool search is on by default, which keeps the context use of idle MCP tools minimal.

**Hooks wait for events.** A hook is an action, such as a script or an HTTP request, that Claude Code runs on a trigger. The triggers are lifecycle events, including tool execution, session boundaries, prompt submission, permission requests, and compaction. By default, a hook loads nothing into context.

| Extension | Present from session start | Deferred |
| - | - | - |
| CLAUDE.md | File content | Nested files under the working directory |
| Skills | Names and descriptions | Full content |
| MCP servers | Tool names, server instructions | Full JSON schemas |